Proxy first, runners second is the update order for runners behind a running self-hosted Agent Proxy in Claude Code. The proxy is updated through its Claude Code version and changes version only on restart. With an `identity:` entry in the secrets file, restrict its cloud access beforehand, since newer proxy versions can permit cloud calls that older ones refuse. Two signals call for updating: a proxy heartbeat refused with status 400 needs the proxy updated, and `Required update to continue:` in a message naming the agent proxy needs the full sequence.